Win rates dipped last quarter, and Leila, a product marketing manager, suspects the cause lies outside the CRM. Her competitor notes are in Google Drive, and the launch schedule is tracked in Asana. So far she has compared the three by keeping several browser tabs open and lining up dates by eye.

In Claude.ai, she can add the Google Drive and Asana connectors alongside her CRM connector. Connectors give Claude access to current data in a user's tools, and adding more of them lets Claude correlate additional factors with sales performance.

Leila asks Claude to pull competitive intelligence from Drive while analyzing win rates, to understand what is influencing deals. She then asks it to cross-reference Asana milestones with pipeline velocity, meaning how quickly deals move through the pipeline, to see how product launches affect sales momentum.